**The `apiRequest` helper**

`apiRequest` is the single helper through which every tool calls the upstream API in the mcp-builder skill's Node/TypeScript guide for v2 of the MCP TypeScript SDK. It lives at module scope and uses the `fetch` that Node 20+ has built in. Whatever the API requires, such as an API key, a `User-Agent` or a version header, is sent from this one place. The guide's example passes the key in an `Authorization: Bearer` header:

```typescript
const response = await fetch(url, {
  headers: { Authorization: `Bearer ${API_KEY}`, Accept: "application/json" },
  // Aborts when the client cancels the call, or after 30 seconds
  signal: AbortSignal.any([signal, AbortSignal.timeout(30_000)])
});
```